`run_team(question)` is the entry point of the Claude Cookbook notebook "Multi-agent teams under latency pressure and budgets" (published September 18, 2026), a Python lead-and-helpers team built on the Messages API. It runs one of three arms. With no options, agents get the stock prompts and no clock. `latency_pressure=True` shows every agent an elapsed-time line and adds a time-matters sentence. `latency_budget_seconds=N` puts the budget on the clock line and adds no sentence. Two inputs raise `ValueError`: pressure combined with a budget, and a budget below 1.

```python
budget = latency_budget_seconds
if budget is not None and budget < 1:
    raise ValueError("latency_budget_seconds must be at least 1 (it is in seconds), or None")
if latency_pressure and budget is not None:
    raise ValueError("pressure and a budget are separate arms: pass one or the other")
```